Delinea Secret Server, a plugin in the Claude marketplace, handles reporting and administration in addition to secrets, according to its listing. For reporting, it can run SQL reports. For administration, the listing names five things that it can manage: folders, users, groups, roles and access requests. These tasks are described as part of working with Delinea Secret Server and the Delinea Platform from Claude.